**`user_profile_id` and `id` in `DeletedUserProfile` (Claude API)**

In the `DeletedUserProfile` object that the Claude API's Delete User Profile endpoint returns, `user_profile_id` is a string holding the identifier of the deleted user profile, prefixed `uprof_`. The object also has an `id` string, which is deprecated. The two fields always contain the same value, so `id` adds no information, and `user_profile_id` is the one to use.